Code intelligence and diagnostics for Lua are available in Claude Code through a plugin built around a Lua language server. Anthropic keeps that plugin in its GitHub repository anthropics/claude-plugins-official, the home of Anthropic's own plugins and of the `claude-plugins-official` marketplace for Claude Code. The plugin is named lua-lsp, and its folder in the repository is `plugins/lua-lsp`.